Streamable HTTP is the MCP transport that the best practices reference of Anthropic's mcp-builder skill (anthropics/skills repository) recommends for remote servers, web services and multi-client scenarios. It provides bidirectional communication over HTTP and supports multiple simultaneous clients. A server using it can be deployed as a web service and can send server-to-client notifications. The reference lists three occasions for choosing it: serving multiple clients simultaneously, deploying as a cloud service, and integrating with web applications.